Luis wants his agent to pull records from a database that requires a password. His first idea is to set the password as an environment variable in the container, or drop it into a config file there.

The `openshell-policy` quickstart in Anthropic's claude-quickstarts repository advises against both. This reference runs Claude Managed Agents sessions in NVIDIA OpenShell sandboxes and holds each one to a signed ceiling on network access. OpenShell has a credential injection feature, but the quickstart does not wire it up, and its README lists credentials among the things it does not cover.

The instruction is direct: "Do not put secrets in a sandbox's environment or files." In the quickstart's design, each sandbox's workload holds only its own session's token. Luis therefore keeps the database password out of the sandbox.